Choosing a model for an application in which Claude edits files means picking from five families. Opus offers claude-opus-5-6, claude-opus-5-5, claude-opus-5, claude-opus-4-8, claude-opus-4-7, claude-opus-4-6 and claude-opus-4-5-20251101. Sonnet offers claude-sonnet-5-6, claude-sonnet-5-5, claude-sonnet-5 and claude-sonnet-4-6, and Haiku offers claude-haiku-5-5 and claude-haiku-4-5-20251001. Mythos contributes claude-mythos-5-2, claude-mythos-5-1, claude-mythos-5 and claude-mythos-preview, and Fable adds claude-fable-5-2, claude-fable-5-1 and claude-fable-5. All of these models support the Claude API text editor tool.